An operations lead wants to see how much his warehouse teams message each other in Zoom. His reporting tool already pulls meeting data with the `report:read:admin` permission, but no chat API appears in that permission's list.

Chat reporting has its own classic Zoom OAuth scope, meaning its own named permission for an app to request: `report_chat:read:admin`. The classic scopes reference bundled with the Zoom plugin's oauth skill, in anthropics/knowledge-work-plugins, places it in the Report category and describes it as "View your team chat history report". Exactly two APIs are associated with it:

- Get chat message reports
- Get chat sessions reports

Because neither is listed under `report:read:admin`, the tool should add `report_chat:read:admin` to the scopes it requests, one API serving message reports and the other session reports.